Reinstating a lapsed policy does not start the clock for the 30-day fraud indicator in the desk_agent eval, which backs the latency cookbook in anthropics/claude-cookbooks. The dates that do start it are policy inception and any change log entry reading "limits increased", and the count runs from the date as printed. This limit on the indicator is written into step 9.9, "Fraud score", of the invented Acme Insurance policy manual.